**Q: Do I need to do a full migration before I can benchmark a different Claude model's latency? That's a lot of work for a model we might reject.**

A full migration can wait, but part of the work can't. Switching Claude models for latency is a migration, and a candidate model can have breaking changes relative to the one you run today. Before timing it, apply those breaking changes so the candidate runs the way it would ship.

Make them in a test runner or behind a flag. Then compare the candidate on your eval in seconds per completed task, with output tokens per task beside it. Save the complete migration workflow for the model you decide to move to.